**Inventory worksheet: marking each Claude workload in or out of Access Transparency**

Access Transparency records human views of customer content by Anthropic personnel, but only for covered content. List each workload you run and fill in three columns.

**Column 1: origin of the content.** Coverage starts with prompt and response content sent through the Claude Messages API or Claude Code sessions. Write "out" for these products:

- Claude for Enterprise and Claude Apps: claude.ai Enterprise seats, Claude for Work, Cowork and Claude in Chrome
- Consumer plans: Claude Free, Pro, Max and Ultra

**Column 2: API or feature.** Access Transparency follows zero data retention (ZDR) here. An API or feature qualifies only if the feature eligibility table in Anthropic's data retention guide marks it ZDR eligible. The Files API, the Message Batches API and Anthropic-hosted stateful applications are examples that ZDR doesn't cover, so they are out.

**Column 3: platform.** The product or platform has to be listed as covered in Anthropic's Surface eligibility table. Amazon Bedrock and Claude Models on Google Cloud (Google managed) are partner-operated and therefore out. Look to those platforms' own transparency controls instead.

| Sample workload | Result | Deciding column |
|---|---|---|
| Overnight job on the Message Batches API | Out | 2 |
| Staff using Cowork | Out | 1 |
| Service calling Claude on Amazon Bedrock | Out | 3 |
| Documents stored with the Files API | Out | 2 |

A row that passes all three columns still has to clear the feature's remaining exclusions before you mark it "in".